**Repo not showing in the Sync from GitHub list on claude.ai. Fix?**

Start by searching for it or typing it in `owner/repo` form. The list in that **Organization settings** dialog shows private and internal repositories, so keep the repository's visibility in mind too.

If it still isn't there, install the Claude GitHub App, which is what claude.ai's organization plugin sync uses to read github.com repositories. Scroll to the bottom of the list and select the **Install the Claude GitHub App** link. When the list contains no repositories at all, you get an install button in that spot instead of the link. On GitHub, grant the app access to your repository, then go back to the dialog and choose it.